Which specific action shows that an email series has done its job and the recipient should leave it? Claude is told to settle that success definition before writing a single email. The same planning step covers how urgency, value or intensity escalates from one message to the next, which journey stage each email serves (awareness, consideration, decision, activation, expansion), and what narrative arc runs from first email to last. This step is Sequence Strategy, the first stage in the process of the email-sequence skill in the Marketing plugin of Anthropic's knowledge-work-plugins repository.